Canto, a digital asset management company using Claude, ran an exercise to decide where to start with agents. It assumed it had bought only the customers and the ARR (annual recurring revenue) they generate, and asked what it would build if the business had been designed for an agentic operating platform from day one. CEO Wain Kellum told Anthropic that this produced a long list of things to build and showed skill gaps to close. Agents were then built by individuals, at the functional level, and by the AI Ops team on the biggest bets.